The preserved-thinking prefix check on Claude Platform compares thinking blocks sent back to a model, for example Claude Fable 5.1, with the conversation that produced them. Its rule about client-written summaries has a broad scope: wherever the check runs, thinking in turns kept after such a summary fails it. Whether the application uses on-demand compaction, the beta feature in which the Claude API summarizes older turns on request, makes no difference. The rule holds with that feature and without it.